When a Claude Enterprise admin needs to find the security controls for Claude in Excel, Word, PowerPoint, and Outlook, the route starts in Organization settings and continues to Security posture. Anthropic's Claude changelog of December 16, 2026 directs admins there to view the Claude for Microsoft 365 controls that the security center now shows.